A marina's berth-booking service in Java gets a tool call from Claude and needs the boat name and length as typed fields. The developer writes `block.input(BerthRequest.class)`, remembered from another project, and the method does not exist.

In the Anthropic Java SDK, the way to read tool input depends on the block's class. The beta `BetaToolUseBlock` has `.input(MyInput.class)`. The non-beta `ToolUseBlock` and `ServerToolUseBlock` have no `.input()`, and their input is read through `._input().convert(...)`:

```java
record BerthRequest(String boat, int lengthFeet) {}

BerthRequest req = block._input().convert(BerthRequest.class);
Map raw = block._input().convert(Map.class);
```

Converting to `Map.class` needs no custom type. Converting to a custom class carries a condition: the class must be a record, as `BerthRequest` is here, or it must have `@JsonProperty` on its fields.